# Design note: which prompts Claude Desktop added, and which ones administrators could remove

Two Claude Desktop releases dated 2026-10-22 changed when people are asked for permission.

**GitHub writes.** In third-party deployments, v3.6556.1 put the built-in GitHub connector's write tools in two tiers. The first tier asked before every call but could still be allowed, in that release, by an exact `toolPolicy` key or by `"*"`. It covered `issue_write`, `sub_issue_write`, `pull_request_review_write`, `add_reply_to_pull_request_comment` and five write tools that `toolsets` can enable. The second tier held `actions_run_trigger`, which asked every time regardless of `toolPolicy`; the policy could only block it. A later release moved `pull_request_review_write` to that stricter treatment.

**Helper scripts.** An entry in `managedMcpServers`, the list of MCP servers that an organization provides, can name a `headersHelper` or `envHelper` script. Version 3.6556.1 added `headersHelperArgs` and `envHelperArgs` for third-party deployments, which pass arguments so that a single script can serve several servers. For a remote connector delivered by a bootstrap server and using a helper, the approval prompt began showing where the helper's output goes, and it asked again whenever that address changed. People who had approved such a connector were asked once more after updating.

**Plugin pre-approvals.** Version 3.1623.4 made plugins loaded by the app ask before using the tools they pre-approve, provided the organization's Claude Code managed settings (such as `managed-settings.json`) set `allowManagedPermissionRulesOnly`.

**System permission requests on macOS.** Here administrators gained a way to remove requests. For third-party deployments, v3.6556.1 added two keys that apply in Quick Entry and in @-mentions of an app's window. With `quickEntryScreenshotsEnabled` at `false`, screenshots and the Screen Recording request are off. With `quickEntryFileSharingEnabled` at `false`, attaching the file open in another app is off, along with the Accessibility request.